Nebraska LB 525 and California AB 2013 are the two US state AI disclosure laws named, among others, in the claude-for-legal product-legal currency watch, a plugin file last verified on 2026-05-10. The file describes LB 525 as covering chatbot disclosure to minors and AB 2013 as covering training data disclosure. It also lists FTC guidance on AI-generated content and deceptive claims, with an instruction to verify its current state.